# Local, SSH, or WSL: what the Browser pane does in each session

The Browser pane in Claude Desktop's Code tab behaves differently depending on where the session runs. These questions help you choose, or explain what you see.

**Do you want Claude to run the app and verify its own changes?** Claude can start a dev server, frontend or backend, and open it in the Browser pane, and you can ask for that at any time. This isn't possible over SSH. Claude lacks the pane's tools in an SSH session, so it can neither open your app there nor auto-verify its edits. The **Dev servers** menu and any preview servers you configured are unavailable too.

**Is the code on a remote machine, and you still need to see the app?** Start the app's server on the remote machine yourself, then forward its port to your computer.

**Do you need to view a file that Claude linked in its reply?**

| Session | Links that open in the Browser pane |
| - | - |
| Local | HTML, PDF, and video files |
| SSH | HTML files, as a preview |
| WSL | HTML files, as a preview |

**Should cookies survive quitting Desktop?** The **Keep cookies** option in the pane's **⋯** menu controls that. It makes no difference in an SSH session, where cookies are lost under either choice. The same **⋯** menu holds **Clear browsing data**, which removes the data that the Browser has saved.